**Increasing or restyling Claude Opus 5 progress updates**

Progress updates are the messages Claude Opus 5 writes to the user while it works on an agentic task. To get more of this narration, or to change its style, explicitly describe what the updates should look like and provide examples. With Claude Opus 5, positive examples of the communication style you want tend to be more effective than instructions about what not to do.